Update External Key, the beta Claude API endpoint for partially updating an organization's CMEK config, can be called with curl against `api.anthropic.com`. The API key is sent as a bearer token, and the key's ID goes in the path.

```bash
curl https://api.anthropic.com/v1/organizations/external_keys/$EXTERNAL_KEY_ID \
    -H 'Content-Type: application/json' \
    -H 'anthropic-version: 2026-10-21' \
    -H "Authorization: Bearer $ANTHROPIC_API_KEY" \
    -d '{}'
```

The fields to change are placed in the JSON body passed with `-d`, and omitted fields stay as they are.